**Q: In Code sessions, `api.anthropic.com` gets a request right before every web fetch, even though our Claude Desktop runs on Bedrock. Misconfiguration?**

No, that's the Web Fetch domain check. In Code sessions of Claude Desktop on third-party (3P), Claude Code sends the hostname of each page it's about to fetch to `api.anthropic.com` before making the fetch.

Managed configuration offers two ways to end it. Set `skipWebFetchPreflight` to `true` to skip the check, or add `WebFetch` to `disabledBuiltinTools`, which disables the built-in tool itself. Choose the first if people still need Claude Code to fetch pages.